**Do I have to set up a database before I try self-hosted Claude Managed Agents, or does one come configured?**

You can start without one, because having no database is the default. In that state the server holds agents, sessions, session history, and similar data in memory. A restart erases all of it, so an agent you created on Monday is gone if the server process restarts on Tuesday.

After you set up a database, the server stores that data there. A few things go elsewhere even then: file contents go to your file store if the Files API is on, new vault credential secrets go to a secret manager if you configure one, and the server keeps no log files and stores no traces or metrics.